Nine tools appear on the Claude marketplace page of a plugin built for patent workflows in Claude. Three names start with search: `search_patents`, `search_npl` and `search_patent_law_and_standards`. Two start with get: `get_patent_content` and `get_patent_search_guidance`. The remaining four are `lookup_patent_search_entities`, `list_patent_law_and_standards`, `read_patent_law_and_standard` and `grep_patent_law_and_standards`. Together they form the full tool list of the Solve Intelligence plugin, whose tagline is "Search, draft, and chart patents".